**Prerequisites and steps for an application-written file read**

An application-written tool call hands Claude a file's text as a tool result. It requires a file-reading tool, declared on the first Claude API request or added later in a system message, and code that answers Claude's own calls to it. After the next user message, append the pair:

```json
[
  { "role": "assistant", "content": [
    { "type": "tool_use", "id": "toolu_app_agents_md_1", "name": "read_file", "input": { "path": "AGENTS.md" } }
  ] },
  { "role": "user", "content": [
    { "type": "tool_result", "tool_use_id": "toolu_app_agents_md_1", "content": "The file's text" }
  ] }
]
```

The ids must match. On models with preserved thinking, both messages remain, and each new file version gets another pair with a fresh `id`.